**LiteLLM pass-through routes**

Pass-through routes are a LiteLLM feature that can forward any provider path using the provider credential the gateway holds. They work without any entry in `config.yaml`, so that file doesn't show everything the gateway can forward. When LiteLLM, a third-party proxy, acts as the LLM gateway for the Claude for M365 Office add-ins, supply it with a provider credential used only for that gateway, and do so before users connect.